Writing the handover notes for a museum's collection-search tool, a developer reaches the line "external services used and their release status." Curators reach the tool from claude.ai although it sits on a private network, and she isn't sure what the certificate container calls.

The link is a Claude Enterprise MCP tunnel, which exposes a private Model Context Protocol (MCP) server as a custom connector. In a typical install, the `setup` component creates the proxy's server certificate and the certificate authority (CA) that signs it, then adds the CA to the tunnel with a setup token so that Anthropic can verify the certificate. Scheduled runs renew the certificate. The setup component uses the tunnel certificate API, and that API is in beta. The exception is an install that uses its own certificates. The museum kept the generated ones, so her notes record the tunnel certificate API as a beta dependency.